Amazon Bedrock and Amazon Bedrock (bedrock-runtime) appear as two distinct platforms in the availability of Claude's citations feature, and both support it. Citations return the exact passages from supplied documents that back each claim in a response. For each of the two Bedrock platforms, the API is the Messages API, the status is Available, and the coverage is all models.